**What the gateway's own AWS principal needs for `assume_role`**

No Amazon Bedrock permission is required on the Claude apps gateway's own principal, whether an IRSA role or an ECS task role, for an upstream that uses `assume_role` (Claude Code v2.1.281 or later). It needs only `sts:AssumeRole` on the target role. The target role has to accept it with a statement like this one, which has no condition because no `external_id` is configured:

```json
{
  "Effect": "Allow",
  "Principal": { "AWS": "arn:aws:iam::111111111111:role/claude-gateway" },
  "Action": "sts:AssumeRole"
}
```

With an `external_id`, add a `Condition` of `StringEquals` on `sts:ExternalId`. The statement lives in the assumed role's trust policy.